**Which fields should I parse after deleting a session on Bedrock?**

Read `type` and `session_id`. The beta Delete Session (Amazon Bedrock) endpoint of the Claude API, which permanently deletes a Managed Agents session, responds with a `BetaManagedAgentsDeletedSession` object. In it, `type` has the value `"session_deleted"`, and `session_id` is a string containing the ID of the deleted session.

```json
{
  "id": "sesn_011CZkZAtmR3yMPDzynEDxu7",
  "session_id": "sesn_011CZkZAtmR3yMPDzynEDxu7",
  "type": "session_deleted"
}
```

A simple check is to confirm that `type` equals `"session_deleted"` and that `session_id` matches the ID you put in the request path. The third field shown, `id`, is deprecated in favor of `session_id`.